Someone told the developer of a sailing-route planner that Claude reports discarded reasoning in its response. She prints a full Messages API response from Claude Fable 5.2, finds `usage`, and sees nothing about discarded blocks.

The report is the `input_transformations` field of preserved thinking, and it is behind a beta header. Without the header the field is absent, and dropped `thinking` blocks go unreported. She adds it:

```http
POST /v1/messages
anthropic-beta: thinking-binding-controls-2026-08-01
```

From then on, every response from a thinking-capable model carries `input_transformations` at the top level of the body, as a sibling of `usage`, with `[]` when nothing was dropped and nothing failed. The header alone does not turn enforcement on or change what the model receives; that opt-in is the per-request field `thinking.block_binding.prefix_mismatch_behavior`.